Treating internet access as read-only is a mistake when a Claude Managed Agents (beta) cloud sandbox runs with `unrestricted` networking. Posting data, filling in forms, calling APIs and running data-changing scripts are all within the agent's reach, and certain sites change state on a request that only fetches a URL. By default, no pause comes before any of this. The requests go out through the `bash` tool, which can send any request, and the toolset's default permission policy of `always_allow` lets them proceed unapproved.